**Will a very early start date return all Artifacts?**

*My plan for a full listing was to set the "updated after" filter to 1970 so that everything matches. Any problem with that?*

There is one: it can still miss Artifacts. The Claude Compliance API's `GET /v1/compliance/apps/code/artifacts` accepts an `updated_at` object with four operators, all in RFC 3339 format: `gt` (after), `gte` (at or after), `lt` (before) and `lte` (at or before). Multiple operators are AND-ed to the tightest bound.

Those filters match against an eventually-consistent index, so results can lag behind publishing. They also never match Artifacts published before the field was recorded, whose `updated_at` is null, however wide the range is. For compliance-complete enumeration, omit the time filter altogether.